**Briefing: the Fibtec DocuGen plugin for Claude Code**

Fibtec DocuGen is a plugin listed in the Claude marketplace. It is used from Claude Code, and it lets a DocuGen user look up information about their DocuGen credit and their documentation sessions while working there.

*What it reports.* The listing names two kinds of information. The first is the user's DocuGen credit. The second concerns the user's documentation sessions, for which the plugin shows the status and the delivery facts.

*What it cannot do.* The plugin is read-only, meaning that it retrieves information and takes no action of the following four kinds: it cannot upload, it cannot start, it cannot spend, and it cannot download. The pairing of these limits with the reporting functions is direct. A user can see their credit through the plugin, but the plugin has no ability to spend. A user can see the status of a session, but the plugin has no ability to start one. Delivery facts are visible, but downloading is outside its reach.

*Availability.* According to the marketplace listing, DocuGen is in pilot, and the listing states the access condition in a few words: "access is by request." Anyone interested in the plugin should therefore note that DocuGen itself is at the pilot stage and that access has to be asked for.